**Q: The Encryption key field looks like an ordinary dropdown. I can detach our key from the EFS workspace later, right?**

You can't. On Claude Models on Google Cloud (Anthropic managed), choosing a customer-managed key under **Encryption key** for an Enterprise Frontier Safeguards (EFS, beta) workspace attaches that key permanently. A customer-managed key is one that you create in Google Cloud KMS and register with Anthropic so that your data is encrypted with it.

Read the limitations of customer-managed keys first, before you save the workspace's settings on the Data retention page or create the workspace with the key selected. If you aren't ready to commit, remember that your own key is optional: a workspace without one uses an Anthropic-managed key.